An operations manager, Mei, keeps an internal sheet of everything her team plugs into Claude. A colleague wants to link the company's FINNY account, so Mei needs the exact names of the tools that would come with it.

The Claude marketplace listing for the FINNY connector names seven tools:

```
get_campaign_performance
get_help_article
get_upload_status
list_campaigns
preview_prospect_upload
search_help_center
upload_prospects
```

Mei can read these names alongside the abilities the listing describes: seeing and searching campaigns, reviewing a campaign's results, previewing and uploading prospects, following recent uploads, and searching the FINNY help center and reading full articles. For her notes on uploads, the listing says that Claude previews the prospect list first and that nothing is uploaded until the user approves.